An independent bookshop has sent its newsletter through the same mailing service for years. Priya, the manager, wants help attracting more readers but has no wish to move her contacts to another service. She notices the name Poptin on a plugin page and asks whether she would have to adopt it.

She would not. The Email List Growth - Automations.app plugin, listed in the Claude marketplace, can be used with the email marketing tools a user already has. Its listing puts it this way: "Use your existing email marketing tools or optionally try Poptin."

Priya can therefore keep her current mailing service, select "Add to Claude" on the listing, and use the plugin's 16 skills alongside it. Trying Poptin remains an option for her, and the listing does not make it a requirement.